**The shared limit on `/v1/compliance/*`**

The shared limit of the Claude Compliance API is 600 requests per minute for each parent organization. Within a 1-minute window, every call to any `/v1/compliance/*` endpoint is added to one count, whichever key sent it: a Compliance Access Key or the Admin API key of any linked organization. A standalone Claude Console organization has no parent, so the 600-request budget is applied to that organization directly and its Admin API keys share it. Some requests also count against a further limit per parent organization.